**Which plugin-structure file answers your question?**

Beyond its core SKILL.md, the plugin-structure skill in the plugin-dev toolkit (repository anthropics/claude-plugins-official) includes two reference files and three complete example plugins for Claude Code. Match your question to the file.

**You need to know what a manifest field does, how paths resolve, or how validation works.** Use manifest-reference.md. It is the complete field reference for `plugin.json`, the plugin manifest, with descriptions and examples of all fields, path resolution rules, validation guidelines, and minimal versus complete manifest examples.

**You are arranging components and want the layout to scale.** Use component-patterns.md, which covers advanced organization patterns. It treats the component lifecycle (discovery and activation), patterns for organizing commands, agents, skills, hooks and scripts, cross-component patterns, and best practices for scalability.

**You want the smallest starting point.** Open minimal-plugin.md. It presents the simplest possible plugin, with one command and a minimal manifest, and explains when that pattern fits.

**Your plugin combines several kinds of component.** Open standard-plugin.md, a well-structured production plugin with commands, agents, skills and hooks. It has a complete manifest with metadata and a rich skill structure, and it shows how the components integrate.

**You need MCP (Model Context Protocol) servers, shared libraries or monitoring.** Open advanced-plugin.md, the enterprise-grade example. Its topics are multi-level organization, MCP server integration, shared libraries, configuration management, security automation and monitoring integration.